A platform engineer at a sneaker marketplace is writing the merge rule for changes to the company's assistant. A test that passed an hour ago just failed with no edit, and finance wants to hear about cost increases before launch.

The authors of Anthropic's guide to the anatomy of effective commerce agents (September 2026) treat an agent as a non-deterministic system and recommend gating CI on three measures: the pass rate over a few trials, the cache hit rate, and the cost per turn. The first fits her flaky test, and the last fits the finance request.

A pull request usually runs only a chosen subset of eval cases. The guide therefore calls it good practice to run the full suite nightly and before every release, and says cross-team regressions are caught in those runs.